**Briefing: a Code with Claude session on video and Claude Code**

One of the sessions listed for Code with Claude on claude.com is titled "Giving Claude Code Eyes: Building a Local Video Intelligence Pipeline." Its page is at https://claude.com/code-with-claude/session/ldn-ext-giving-claude-code-eyes-building-a-local-video-intelligence-pipeline.

*Subject.* According to its title, the session is about building a video intelligence pipeline that is local. The title presents that work as giving Claude Code "eyes."

*Purpose.* The listing's description opens with the sentence "Extending Claude Code capabilities for creating marketing assets and documentation." Two kinds of output are named there as the aim of the extension. Marketing assets are one, and documentation is the other.

*Arrangement.* The second and last sentence of the description reads "Council of Claude Code instances working together." The setup described therefore involves more than one instance of Claude Code, and "council" is the listing's word for that cooperating group.

Taken together, the title and description announce a session on a local video pipeline, on extending what Claude Code can do for marketing and documentation work, and on instances of Claude Code that collaborate.